Dariela maintains the internal runbook for her company's infrastructure team. One entry covers how administrators clean up organization-level keys for their Anthropic account, and she wants to know whether the latest release of the tool that manages that account as code changes anything she should check.

It does. The Anthropic Terraform provider, installed from the source address `anthropics/anthropic` and in public beta, published version 0.5.0 on 2026-12-21. Its changelog lists a single entry, under Features and labelled **api**: it removes the endpoint that deletes Admin API keys. Dariela therefore reviews the runbook for any step that relies on that deletion endpoint before her team upgrades to 0.5.0. Because the provider is beta pre-release software, Anthropic notes that further development may bring breaking changes that require configuration updates.